**Q: I think I've found a security hole in the way Claude.ai handles MCP connections. Should I just open an issue on anthropics/claude-ai-mcp like I would for any other bug?**

No, keep it out of the public issue tracker. The security policy (SECURITY.md) of the anthropics/claude-ai-mcp GitHub repository says: "Please do not report security vulnerabilities through public GitHub issues." It asks anyone who discovers a vulnerability related to Claude.ai or to MCP (Model Context Protocol) integration to report it through Anthropic's responsible disclosure program instead, at https://www.anthropic.com/responsible-disclosure. The repository's README does point people to Issues for reporting bugs with MCP servers or integrations and for requesting features, but a security vulnerability belongs with the disclosure program.